`thinking.block_binding.prefix_mismatch_behavior` is the per-request opt-in to preserved-thinking enforcement on the Claude Messages API. Preserved thinking checks that the conversation preceding a replayed `thinking` block is unchanged. The field needs the `thinking-binding-controls-2026-08-01` beta header, but the header by itself does not enable enforcement, so measuring the cost of enforcement requires setting the field:

```json
"thinking": {"type": "adaptive", "block_binding": {"prefix_mismatch_behavior": "drop_block"}}
```